The three English language arts tiers in Anthropic's `k12-lesson-differentiation` skill each have a cognitive entry point into the same grade-level text. Below is "Supported access → scaffolded production": the student reaches the task using chunked reading, pre-taught vocabulary, annotation guides and sentence supports. At is standard engagement, in which the student reads the text and completes the task as designed. Above is independent analysis or synthesis, moving beyond retrieval to author's craft, evaluation, cross-text connection or generative production.